**A "thinking…" indicator tied to what the agent is doing**

Field technicians using Hana's maintenance app can't tell whether the assistant is reasoning or stuck. Her workaround shows "thinking…" after three seconds of silence, which is often wrong. The assistant runs on Claude Managed Agents (beta) on Amazon Bedrock.

The Stream Session Thread Events endpoint can send a real signal. She passes `agent.thinking` in the `event_deltas[]` query parameter, which requests early previews:

```http
GET /anthropic/v1/sessions/{session_id}/threads/{thread_id}/stream?event_deltas[]=agent.thinking
```

This preview is start-only. It signals that the agent has begun extended thinking, unlike `agent.message`, which streams `content_delta` fragments. The `agent.thinking` event itself concludes the preview, so Hana turns the indicator on at the start signal and off when that event arrives. Previews are best-effort. She also clears the indicator on `span.model_request_end`, since a model request ended early by an error or interrupt produces no final event.